Amara is writing a Qt dashboard for a film crew that reviews remote takes. She has each incoming picture converted, but she is not sure how to hand it safely from the frame callback to the code that paints the window.

The Qt example in the Zoom plugin's Video SDK Linux guide (Anthropic's knowledge-work-plugins repository) uses a signal. After building a `QImage` from a raw Zoom frame, `QtVideoWidget` emits `frameReceived(QImage)` with `img.copy()`, a step the guide marks as thread-safe. The constructor connects that signal to the `updateFrame` slot, which converts the image with `QPixmap::fromImage` and calls `update()` to trigger a repaint. `paintEvent` then draws the stored pixmap into the widget's rectangle.

```cpp
emit frameReceived(img.copy());

void updateFrame(QImage img) {
    pixmap_ = QPixmap::fromImage(img);
    update();  // Trigger repaint
}

void paintEvent(QPaintEvent*) override {
    if (!pixmap_.isNull()) {
        QPainter painter(this);
        painter.drawPixmap(rect(), pixmap_);
    }
}
```